**Repairing the installed-plugins file in Claude Code**

Correcting broken JSON in `~/.claude/plugins/installed_plugins.json`, or restoring the file from a backup you made, makes it readable again. Before editing, run `claude plugin list` in the shell, because a different fix applies when it reports a record that this version of Claude Code can't read. Both routes end with a new interactive session, which lets Claude Code swap your marketplace (plugin catalog) for the one declared in your organization's managed settings. These steps resolve the error that begins `The list of installed plugins (installed_plugins.json) could not be read`.